A student has a server with a chat widget running on his laptop at `http://localhost:3000/mcp` and wants to try it in Claude Desktop. He can't find a way to enter the address directly.

Version 0.1.0 of the build-mcp-app skill, in Anthropic's mcp-server-dev plugin, says current Claude Desktop builds still require the `command`/`args` config shape, with no native `"type": "http"`. The skill wraps the server with `mcp-remote`:

```json
{
  "mcpServers": {
    "my-server": {
      "command": "npx",
      "args": ["-y", "mcp-remote", "http://localhost:3000/mcp",
               "--allow-http", "--transport", "http-only"]
    }
  }
}
```

The last two arguments matter for widgets, the interactive components an MCP app renders in chat. Forcing `http-only` transport keeps the SSE probe from swallowing widget-capability negotiation.